**Ranking the evidence for prefix breaks**

The API's own diagnosis, the diff of consecutive request bodies, and the harness code are the three places to find history edits that break preserved thinking, listed from strongest evidence to weakest. Preserved thinking is the Claude API check, on models such as Claude Fable 5.1, that invalidates thinking blocks after earlier content changes. The diff and the code read come first in time, since they show where to look before money goes to replays. Later, once the API has named the shape of a break, they narrow it to a line of code.